**Reading `is_coordinated` instead of the ID prefix**

`is_coordinated` is a field on project objects in the Claude Enterprise Compliance API. It is `true` for a project in the new projects experience (one ongoing conversation that Claude coordinates) and `false` for a classic project (a bundle of chats). The first kind has IDs starting with `chan_` and the second with `claude_proj_`, but project IDs should be treated as opaque strings, so the field is the thing to test. Both ID forms are accepted by the chat, file, and project endpoints that read a project by ID.